`[ENOSPC]` and `[EDQUOT]` are install errors in Claude Desktop SSH remote sessions, and they mean that a disk or quota is full. The start of the message shows which machine needs room. If it begins with `Couldn't prepare the deploy locally`, free space on the device that runs Claude Desktop. With any other opening, free enough space in the SSH user's home directory on the remote host.